**Q: All my docs are Markdown with `##` headings. Quickest Python to get one chunk per section?**

Split on the header markers with a regular expression. This is structure-based chunking, which divides text along a document's own structure for use in a RAG (Retrieval Augmented Generation) pipeline such as one built on the Claude API:

```python
import re

def chunk_by_section(document_text):
    pattern = r"\n## "
    return re.split(pattern, document_text)
```

The pattern `r"\n## "` matches a newline followed by `##` and a space, and `re.split` returns the text between those markers as a list. A report with an opening line, a Medical Research section and a Software Engineering section comes out as three chunks. The method depends on guaranteed structure, so it does not suit plain text or PDFs that lack clear markers.